`CLAUDE_CODE_SHELL_PREFIX` hands its wrapper one argument per command. In Claude Code, each wrapped shell command, such as a Bash tool call, a hook or the command that starts a stdio MCP server, arrives as a single shell-quoted string in `$1`. The wrapper is responsible for re-evaluating that string so that the command runs. The words of the command are not spread across separate arguments.